`404 not found` and `400 Invalid agent ID` are two setup errors in the Chat SDK × Claude Managed Agents quickstart (`managed-agents/chat-sdk` in anthropics/claude-quickstarts). A generic `404 not found` on every request, starting with the very first, likely means the org has no Managed Agents access at all. The SDK sends the `managed-agents-2026-04-01` beta header on every call, so the code is not at fault, and the fix is to use an org that has access. `400 Invalid agent ID` points to `.env`, which still holds the `agent_...` placeholder. Re-paste the ID printed by:

```bash
npm run setup
```